**Claude Cowork and messy audit folders**

Claude Cowork should be pointed at the mess when preparing for an audit, not just at the polished files. A "to be organized" folder full of random scans and downloads is exactly the place to start. Claude, working in the Claude desktop app, can make sense of poorly named files from their content, so an uninformative file name is no reason to leave a document out of the task.